**What does the account team handle for the EFS list and marks?**

*Experienced integrator, new to EFS. We can't call the API for the eligibility list right now, and a separate marking request got a 403. Who do I go to?*

Both go to your Anthropic account team. If you can't use the API, ask them for the Enterprise Frontier Safeguards (EFS) eligibility list and for every new version of it. Each one arrives as a CSV file along with the ID of that version.

They're also the contact for a 403 error on a request that marks a customer as eligible. Check your arrangement before writing, though: if your customers apply to Anthropic directly, you don't get the list or mark customers, and the 403 is expected.